**Configuration sections read by dpa-review**

The `dpa-review` skill in Anthropic's privacy-legal plugin loads its playbook from two sections of `~/.claude/plugins/config/claude-for-legal/privacy-legal/CLAUDE.md`. One is `## DPA playbook`, which supplies the positions for reviewing a Data Processing Agreement (DPA). The other is `## Privacy policy commitments`. The skill gives its reason for reading the second one directly: "the DPA can't contradict what the privacy policy promises."